A sailing club's rules assistant pastes racing rules into its prompt and asks for numbered tags, which often point to the wrong rule. The developer drafts a redesign, and the team's template asks for each feature's zero data retention status.

The redesign calls for search result content blocks on Claude Platform. A `search_result` block holds text passages plus a `source` and a `title`, and with citations enabled, each citation in the answer carries those two values.

```json
{
  "type": "search_result",
  "source": "racing-rules-part-2",
  "title": "Right of Way",
  "content": [{ "type": "text", "text": "A boat on port tack keeps clear..." }],
  "citations": { "enabled": true }
}
```

For the template, search results are eligible for zero data retention, so a developer who needs it can use them. The entry needs two qualifiers: restrictions apply to Covered Models, and the applicable endpoint is `/v1/messages` with a `search_results` source.